Coaches at a rowing club want an activity feed showing when the training-plan agent consults or updates its notes, and a way to check earlier wordings. The agent runs on the club's own server, and the developer is hunting for a special notification to subscribe to.

With Claude Managed Agents (beta) in a self-hosted sandbox, the session's event stream already has the information. The agent handles a memory store through its file tools, so its memory reads and writes show up as ordinary tool events.

Earlier wordings need no extra system either. Memory versions and redaction behave as they do for cloud sessions, and so do viewing and editing memories in the Claude Console. A `write` or `edit` event reflects the local copy; the worker uploads the change afterward.